Some findings exist only in the comparison of two filings. In a biotech example, Claude Opus 5.5 linked an FDA safety request disclosed in the 10-K to an unexplained R&D guidance increase in the 10-Q, and it could do so only because both were in context together. Without the 10-Q, that cross-check disappears with no warning, and without the trial protocol, the memo's trial-design analysis is left unsupported. A missing filing is a silent failure in Claude due diligence, which is why all documents go in up front.